**Questions administrators ask about renaming and deleting Claude Enterprise groups**

*Can the Admin API change a group's name without recreating the group?*
Yes. For Claude Enterprise (claude.ai) organizations, `POST /v1/organizations/rbac_groups/{rbac_group_id}` updates the group in place. With the Python SDK:

```python
import anthropic

client = anthropic.Anthropic()

group = client.beta.organization.rbac_groups.update(
    "rbac_group_01UvWxYzAbCdEfGhIjKlMn", name="Platform Engineering"
)
```

*Can that update call attach roles to the group?*
No. The endpoint can change `name` and nothing else.

*Which call deletes a group, and what comes back?*
`DELETE /v1/organizations/rbac_groups/{rbac_group_id}` deletes it and responds with the `id` and `type: "rbac_group_deleted"`.

```python
deleted_group = client.beta.organization.rbac_groups.delete(
    "rbac_group_01UvWxYzAbCdEfGhIjKlMn"
)
print(f"id: {deleted_group.id}")
```

*Are people removed from the organization when their group is deleted?*
They are not. Each member remains a member of their organization.

*What do they lose, then?*
The permissions of the roles that were attached to the group. Also, if the group had a spend limit, that limit stops applying to its former members. Deletion therefore removes a restriction as well as a grant.

*What key do these two calls need?*
An Enterprise Admin API key carrying the `write:rbac_groups` scope.

*Why would a rename or a delete return 400 with the right scope?*
The group may have `source_type: "scim"`, which marks a group provisioned by the identity provider. The API can read these groups, but it rejects attempts to rename or delete them because the identity provider owns them. Groups with `source_type: "direct"`, created in claude.ai organization settings or through the API, accept both calls.